"A correct answer from flawed reasoning is a failure. If incomplete, say so honestly. Never hide gaps." Solver agents given those instructions report a Verdict with three possible values: complete solution, partial result or no progress. Alongside it come five more fields, named Rounds, Method, Detailed Solution, Answer and Self-verification notes. Intermediate rounds are left out, so only the final state is returned. This output format belongs to the workflow of Anthropic's math-olympiad skill in the GitHub repository anthropics/claude-plugins-official.